**Exit codes of Claude Code hooks**

A hook's exit code is the signal Claude Code reads, once the hook has finished, to decide whether the triggering action continues. Hooks are user-defined handlers that run automatically at points in Claude Code's lifecycle, and the action might be a tool call or a prompt. Exit 0 means success. Exit 2 means a blocking error. Any other code, or a different failure such as not starting or printing invalid JSON, is a non-blocking error. What the hook prints to stdout can change the outcome, and some events have their own rules.